**Version, content type and gcloud token for a Claude count**

Authenticating with the output of `gcloud auth application-default print-access-token` while also stating the API version in an HTTP header is the pattern for counting Claude tokens at `claude.googleapis.com`. The request marks its body as JSON, names version `2026-10-21`, and places the access token after the word `Bearer`:

```
Authorization: Bearer $(gcloud auth application-default print-access-token)
anthropic-version: 2026-10-21
Content-Type: application/json
```

Those three headers make up the set that a Token Count API call sends on the route named Google Cloud (Anthropic managed).